A software developer wants to reason through a tricky database design during a walk, but he assumes that talking to Claude aloud gets him a lighter model suited only to quick questions, so he saves hard problems for his keyboard. He doesn't need to. Claude's voice mode can use the same Claude models as text chat, so it can keep up with harder questions.

Which models he can use follows his plan. When he turns voice mode on, it starts with the model he last used in text chat (for example, Sonnet, Opus, or Haiku) and automatically switches to the latest generation of that model. If his last typed chat used an older Opus generation, voice mode begins on the newest Opus.

He can change models mid-conversation with the model selector. Claude Fable is not currently available in voice mode.